Grammar notes for a Spanish tutoring app are fetched by a middleware layer, which tucks them into the tutor's previous reply before forwarding the conversation to Claude. Those requests are rejected.

Placement is the cause. A `search_result` block passes your own content, with a source and title, so that Claude can cite it. The Messages API accepts these blocks only in user messages, on every model, and rejects an assistant message that carries one. Two positions are valid: the top level of a user message, or inside a `tool_result`, which itself travels in a user message. The middleware should add the notes to the learner's turn:

```json
{
  "role": "user",
  "content": [
    {
      "type": "search_result",
      "source": "https://example.com/ser-estar",
      "title": "Ser vs. Estar",
      "content": [{ "type": "text", "text": "Use estar for location." }],
      "citations": { "enabled": true }
    },
    { "type": "text", "text": "Which verb fits 'I am at home'?" }
  ]
}
```

Managed Agents is narrower and accepts the blocks only in tool results.